**What's in `configs.write` on `anthropic_beta_bedrock_agent`?**

Two read-only attributes. The full path is `tools.agent_toolset_20260401.configs.write`, part of the Anthropic Terraform provider's `anthropic_beta_bedrock_agent` data source, which describes a Managed Agents agent on Amazon Bedrock. The first attribute, `enabled`, is a boolean. The second, `permission_policy`, is the permission policy for tool execution, and it is a nested block containing `always_allow`, `always_ask` and `auto`. Compared with the neighboring `web_search` config, `write` is smaller: both have `enabled` and `permission_policy`, but `web_search` additionally exposes `allowed_domains`, `blocked_domains` and `user_location`.